A skeptical biostatistician asks whether extraction rules changed any measured result. For clinical-note-extract, a skill in Anthropic's experimental Claude for Healthcare plugin, the README reports scores without and with the worker rules on synthetic adversarial cases. Six traps, or types of misleading input, improved:

| trap | without rules | with rules |
|---|---|---|
| negation | 1/3 | 3/3 |
| family_history | 0/1 | 1/1 |
| multi_axis | 0/2 | 2/2 |
| indication_vs_finding | 0/1 | 1/1 |
| parametric_leak | 2/3 | 3/3 |
| batched_refusal | 0/1 | 1/1 |

She should read these numbers cautiously. They came from a single run with N=1 per trap for most rows, and the README says to expect ±1 variance across runs. It does not name the model version that was tested.